On Monday, the Terraform pipeline of a game studio starts failing for its live-operations Slack channel. The commit only edited Claude's instructions, yet the edit never landed. Over the weekend, an organization owner had moved the channel onto a restricted runner pool.

This is expected behavior for Claude Tag's Terraform resources (beta, Claude Enterprise organizations only). An apply that would change or clear a restricted pool's ID fails with `runner_pool_restricted`, and it stores none of that resource's changes, which is why the `instructions` edit was lost too. The rule covers channels and workspaces alike, and it includes a resource's first apply and an apply of `settings = {}`.

Retrying does nothing: each apply fails until `environment_id` names the pool. Read the `ccpool_` ID from `settings.environment_id` in the channel's data source, set it as the resource's `environment_id`, and apply again.